Claude for Government, Anthropic's platform for federal and state agencies, includes oversight measures on both the agency side and the Anthropic side. Administrative actions are recorded in an audit log, and organization administrators can review that log. Sensitive operations carried out on Anthropic's side require approval from two people.